Only one JSON schema exists in a ferry operator's feedback analyzer, and it never changes. Even so, when the last boat docks and the day's comments are sent all at once through Claude Models on Google Cloud (Google managed), compile errors appear before Claude produces anything.

Schema variety isn't the only factor with structured outputs. The schema compilation errors (429 `rate_limit_error` with code `schema_compilation_rate_limit_exceeded`, and 529 `overloaded_error`) are more likely for three kinds of request, even with a single schema:

- requests on Amazon Bedrock or Claude Models on Google Cloud (Google managed), where the used-up compile share also returns 529
- requests from an organization with HIPAA readiness enabled
- requests in a workspace with a customer-managed encryption key

The ferry operator falls in the first group. It should send the comments more slowly, spreading them over the evening, and retry failed ones later.